A developer running a recipe chatbot builds one tools slice and one system prompt slice at startup and hands them to every conversation. After she edits an entry for one visitor, another visitor's requests carry the change.

Message threads (beta) in the Anthropic Go SDK, which keep each conversation on the server, do not copy the slices, maps and pointers passed to them. Edits to those values can reach later requests, including automatic resumes of a turn that stopped early. The fix is to give each user their own thread from `client.Beta.Messages.NewThread(...)` and their own values. Sharing also happens within one thread: `Fork` and `NewToolRunner` share that thread's `MCPServers` slice instead of getting a copy.